How long should a firm's first write-up on a company be, and how many visuals should it hold? A trainee moving from accounting into stock research needs a target. The quality checklist in the initiating-coverage skill, in the equity-research plugin of Anthropic's anthropics/financial-services repository, gives ranges for the Word (DOCX) initiation report. It should run 30-50 pages, counted in the final document, and 10,000-15,000 words. It should embed 25-35 charts, all actual PNG/JPG image files rather than text descriptions, and 12-20 comprehensive tables. Charts and tables are to be interspersed throughout the report, not grouped at the end. The checklist leaves blanks for writing down the chart and table counts, and for a short report its instruction is direct: "If under 30 pages: STOP and add more content".